**Having the API write a thread's summary**

Developers who use Claude message threads (beta) and don't want to write conversation summaries in their own code can let the API do it when the conversation hits a token threshold. Compaction on demand is not an option here, since threads don't support it. The threshold route is open on Claude in Microsoft Foundry, Claude Platform on AWS and the Claude API, where a thread takes one form of the edit named `compact_20260112`.